Before upgrading a grant-writing assistant to Claude Fable 5.2, a nonprofit's developer plans to remove several features: "try again", saved checkpoints, forked drafts and the option to fix a typo in the last message. She fears that they all count as rewriting history.

They can stay. Preserved thinking on Claude Fable 5.2 requires that the system prompt, tools and messages before a `thinking` block match what produced it. The following do not change that compared prefix and need no fix:

- a retry
- a regenerate, rewind, restored checkpoint or branch
- the latest turn edited and resubmitted
- server-side threshold compaction and context editing, because the check compares the conversation as it was sent

A model switch is not a prefix edit either. A separate model check decides whether the current model can read a block. All of these are Tier 0 and belong outside any report of breaks.